The practice director of a cardiology group is the Primary Owner of its Claude Enterprise organization. He opens the settings to prepare Claude for patient data and finds that the button he needs is gray and does nothing when clicked.

Some Claude Enterprise organizations can't enable HIPAA from organization settings. For a Primary Owner who sees "Enable" grayed out under Organization settings > Data and privacy > HIPAA Compliance, the next step is to hover over the button, which shows what to do. If the message says to contact Anthropic Support, he reaches out to them and requests HIPAA.

Sending the request doesn't turn anything on. HIPAA isn't enabled until a checkmark appears in the HIPAA Compliance section of organization settings.